**`--scope user` with `claude mcp add-json`**

`--scope user` is a flag for Claude Code's `claude mcp add-json`, the command that adds a Model Context Protocol (MCP) server from a JSON configuration. With the flag, the server goes into your user configuration instead of the project-specific one. The JSON argument is written the same way as without it, escaped for your shell and matching the MCP server configuration schema.

```bash
claude mcp add-json <name> '<json>' --scope user
```